Priya administers Claude Desktop on third-party (3P) for a logistics company. She already lists the hosts that the agent may reach, and she assumes she must write a second list for the engineers who work in Code sessions, which run Claude Code inside the app.

A second list isn't needed. In Code sessions, the egress allowlist, `allowedEgressHosts`, reaches Claude Code as managed settings. It feeds two things there: Claude Code's own Web Fetch tool, which retrieves the contents of a URL, and the sandbox that shell commands run in.

One exception matters for Priya. If her team deploys Claude Code managed settings separately, those can take precedence, and then `allowedEgressHosts` doesn't reach Web Fetch and the shell sandbox this way. When a listed host seems to have no effect in a Code session, she checks for such a separate deployment.